**Q: I already put `cache_control` on my context. Shouldn't the very first question be fast too?**

No. With standard prompt caching on the Claude API, nothing happens until the user has typed and submitted the question. That one request then does two jobs: it loads the context into the cache and it generates the response, so the user waits for both.

The Claude Cookbook's speculative prompt caching example (May 15, 2025) shows this baseline. Its standard-caching run reported 151629 cache creation input tokens, 0 cache read input tokens, and a time to first token of 20.87 seconds. The three seconds of simulated typing beforehand did nothing for the cache. Speculative prompt caching, which warms the cache during typing, is the pattern meant to shorten that first wait.